A settings drawer in a screenwriting assistant lets writers change the model or the thinking configuration at any moment. Since follow-up requests were slimmed down to the newest message, touching that drawer breaks the chat.

The assistant relies on a message thread, the Messages API beta (header `message-threads-2026-08-12`) that holds a conversation server-side. These fields must stay identical across one thread:

- `model`, `tool_choice`, `thinking`
- `context_management`, `output_config`
- top-level `cache_control`
- the set of `anthropic-beta` values
- the `skills` in `container`
- `mcp_servers`, apart from each server's authorization token

Any difference produces a 400 `thread_fingerprint_mismatch`, and the error names the fields involved. When a writer changes one of these settings, the app should send a new request with `"thread": {"type": "create"}`, its own full copy of the conversation, `system` and `tools`, then continue from the new response `id`.